Claude Tag Bundles are how Claude gets access to things such as repositories. They are treated in two ways by read-only mode, the organization setting that limits manual changes in claude.ai and Slack for teams using the Claude Tag API (beta, Claude Enterprise only). A person's attempt to attach or detach a Bundle is refused. Editing what a Bundle holds is an exception and stays open to people.